The Zoom plugin for Claude's reference "Web: Joining Meeting Timeout / Browser Restriction" ends its four debug steps for the Zoom Meeting SDK for web with an asset check and a policy question. Step three is to verify in the DevTools Network tab that the page and SDK assets load without 4xx or 5xx errors, the HTTP status ranges for client and server errors. Step four applies only in an enterprise environment: ask for the organization's allowlist policy for Zoom web traffic.